`plugins` and `plugin_marketplaces` are optional inputs of the Claude Code Base Action, the GitHub Action that runs Claude Code inside workflows. The first lists the names of Claude Code plugins to install. The second lists the Git URLs of plugin marketplaces to install. In both inputs the entries are separated by newlines, and both default to an empty string.